A developer who wants Claude Code Review to be more thorough, to run at different times, or to cover another repository has to ask an Owner or Claude Ship admin, who controls the review level, **Review runs**, and the repository list. Adding a check or otherwise adjusting what reviews flag needs no such request, because the developer can commit two files to the repository: `REVIEW.md` and `CLAUDE.md`.